A podcast network's tool collects the show notes that Claude sends to connectors in cloud sessions. For some calls it finds a string starting with `sha256:` and no matching text anywhere.

In some organizations, Claude passes long connector text through a file. A Compliance API remote session transcript (Claude Enterprise only) then shows `sha256:<hash>:<path>` in the `tool_use` block's `input`, where the long argument would be. The `tool_result` ends with one entry for each reference: the line `[Text from file sha256:<hash>:<path>]`, then the text.

An unmatched reference is a normal case to handle. The entry can be missing, for example, when the call was denied, the user stopped Claude while it was running, the text was edited before it was sent, or the session ran on a self-hosted runner pool. File uploads and attachments use the same kind of reference and get no entry.